**A harvest crew that speaks four languages**

A fruit farm's scheduling app has a Claude assistant that explains shifts and picking instructions. This season's crew writes in several languages, and the developer is pricing a separate vendor for the non-English messages, assuming the assistant is English-only in practice.

Multilingual support is a Claude Platform feature: Claude works in many languages, with strong performance relative to English. The developer can send each worker's message to Claude as it was written and ask for the reply in the same language, using one assistant for the whole crew.

"Many languages" is not a promise about every language, and "strong relative to English" is not a claim of identical results. Trying real messages in each of the crew's languages shows whether the extra vendor is needed at all.